Omar leads a small contracts team and keeps trying to describe, in adjectives, what a well-drafted vendor agreement summary reads like. "Tight, but complete" hasn't got him the result he wants from Claude Cowork. When a new paralegal joins, he skips the adjectives and hands over five past summaries, the style guide and the clause library.

He can do the same for Claude through a skill, which is a reusable folder of files and resources that teaches Claude Cowork one kind of work. The files he hands a new teammate are what a skill calls references: examples of good output, style guides, clause libraries, and past work that sets the bar to match. References are how Claude learns what "good" looks like for that kind of work, so Omar's onboarding bundle belongs in the skill as its references.